**Q: I'm brand new to all this, and the black window with the blinking cursor scares me a little. Is there any way to use Claude Code with a normal app window?**

Yes. The Claude Desktop app gives you a graphical interface for Claude Code, so you can use it without opening a terminal at all. Downloads are available for macOS, Windows, and Linux, so pick the one that matches your computer.

The terminal version remains an option if you get curious later. Claude Code has a terminal guide for people who have never used one, and it shows how to open a terminal and paste the install command. For someone who prefers a graphical interface, though, the Desktop app is the fit.